**Q: I keep seeing Lokalise listed as a Claude customer. What does the company actually do?**

Lokalise is a localization platform, founded in Europe, that helps global software teams deliver their content in multiple languages. Its platform combines three things: automation, AI orchestration and collaboration. The connection to Anthropic is its AI translation engine, which Lokalise powers with Claude through the Claude Platform. The customer case study on claude.com lists Lokalise as a small software company located in Europe, and it describes the result of using Claude as higher quality translations with less need for manual editing. The model that Lokalise integrated, according to that case study, was Claude 3.5 Sonnet.